A senior developer has found the line behind a failing test in translated code. Patching it would turn the suite green, but he suspects the same mistake is hiding where no test looks.

Run 2 of the Claude Code Migration Kit (tinyexpr, C to Rust, 2026-06-11) traced its two port bugs to one root cause, a silent gap in the rulebook of translation rules. The tinyexpr C code uses one sentinel, NULL, for both allocation failure and structural parse errors, and the translation mapped both the same way. A rule amendment was written first. A sweep then found the same pattern in three more places that no test exercises. The run notes sum it up as "One failing test, one amended rule, four corrected sites" and present it as evidence for the kit's fix-the-rule-not-the-instance loop.